**No half-applied labels after a failed request**

An integration that sends several labels for one claude.ai project doesn't have to work out which of them were saved when the request is refused. None were. The Admin API for Claude Enterprise project tags, which is in beta, changes nothing on the project if it rejects even one tag in the request. The valid tags in that request therefore still need to be sent again once the refused one is fixed. This is how a project tags update behaves, which is `client.beta.organization.apps.projects.tags.update` in the Python SDK.